**Q: On a fresh install my agent finds zero Agent Skills. My template still renders the skills section, just empty. Harmless?**

It isn't harmless, because an empty section would confuse the model. When discovery finds no skills, omit both the skill catalog (the list of available skills) and the behavioral instructions that explain how to load them.

In practice that means two things. Don't emit an empty block like this one:

```xml
<available_skills/>
```

And don't register a skill activation tool, such as `activate_skill`, when it has no valid skill names to accept. Make the catalog, the instruction block and the tool registration conditional on at least one skill having been discovered.